Claude Platform OAuth is classed as a Beta Service, which means that it is prerelease software. Anthropic provides it under two sets of terms: the agreement that you already have with Anthropic, of which the Commercial Terms of Service (anthropic.com/legal/commercial-terms) are one example, and the Service Specific Terms (anthropic.com/legal/service-specific-terms). This status covers the Claude buttons for sign-in and for Linked billing that a developer adds to an application.